**Q: Does the message thread helper queue my messages when a request fails? I was about to discard my late result right after passing it in.**

Hold on to it. The SDK's helper for message threads, a Messages API beta, keeps nothing from a call that fails before a response starts: the messages you gave to that call are dropped. An API error counts as such a failure.

This matters with async tools, since the dropped messages may contain a late result, the output of a long call that finished after the conversation moved on. Keep the messages in your own code, and if the helper call fails that way, send the same messages again. Results that the helper does replay are resent as you sent them.